**To save setup time I pointed a load-test Claude apps gateway at the Postgres database our real gateway uses. It refuses to start. Bug?**

That's intended. With `load_test_mode` turned on, the gateway won't start against a database in which any developer has already spent anything, and a database serving real usage typically fits that description. Create a separate, empty database for the load-test deployment and point `store.postgres_url` at it. The environment variable name here is your choice:

```yaml
store:
  postgres_url: ${LOAD_TEST_POSTGRES_URL}
load_test_mode:
  enabled: true
```

The mode needs Claude Code v2.1.282 or later on the gateway server. Keep it off any gateway that developers use, since it replaces every model response with a canned reply.